**Two ways an agent's capabilities change, two cache outcomes**

When the capabilities available to a Claude API agent shift during a conversation, the prompt cache result depends on the mechanism. If a deferred tool's definition arrives inline as a `tool_reference` block, the prefix is untouched and its cache survives; that path is discovery through tool search. If a web tool is switched on or off, the system and messages caches are invalidated; that applies to both web search and web fetch.